**Resend your messages after an error with no response**

A call can fail before Claude's response begins, for example with an API error. If that call was meant to deliver new messages on a message thread, such as an async tool's late result, hold on to them and pass them in once more. The reason is how the SDK's thread helper behaves: it discards whatever messages the failed call received. Message threads are in beta on the Claude Messages API under `message-threads-2026-08-12`.